Upload first, mount second: that is the order for handing a spreadsheet export to a fresh Claude Managed Agents session from Ruby. Step one returns an object whose `id` identifies the uploaded file. Step two creates the session and pairs that ID with the path where the file should appear. The beta calls involved are `client.beta.files.upload` and `client.beta.sessions.create`, the latter with a `resources:` entry containing `file_id` and `mount_path`.

```ruby
require "pathname"

upload = client.beta.files.upload(file: Pathname("orders.csv"))
puts "File ID: #{upload.id}"

client.beta.sessions.create(
  agent: agent.id,
  environment_id: environment.id,
  async_tools: {type: "enabled"},
  resources: [{type: "file", file_id: upload.id, mount_path: "/orders.csv"}]
)
```